The choice of Analytics API key in Claude for Government depends on the report being built. One organization's numbers, a per-member breakdown, or an hourly breakdown all come from an organization's key. When a tenant administrator or a team needs to bring the usage and estimated cost of multiple organizations into its own tooling, the matching credential is a tenant usage key, a feature that is in beta.